Seeing `chat`, a value matching `permission_*`, or `capability_access_all` in the `action` of an Anthropic RBAC Role's permission points to one vocabulary. The first is a product-feature entitlement, the second is an admin-panel permission entitlement, and the third is a blanket capability-access mode, whose counterpart is `capability_access_all_ga`. In the public-beta Anthropic Terraform provider's `anthropic_rbac_role_permissions` data source, these three categories make up the actions of an `organization` grant.